**Q: What are the page-break rules for Design pages in Anthropic's lesson differentiation skill, and what happens to leftover space at the bottom?**

The `k12-lesson-differentiation` skill tells Claude to plan each page's height before writing it and to budget element heights, because anything rendered past a page's limits gets cut off. Each page is filled before the next begins. A new page starts when the next task or section won't fit, or where `differentiation.json`, the file holding the lesson's content, starts one. As for leftover space, a writing space or grid that comes last on a page runs down to the bottom margin. The extra height goes to the space someone writes in and never to a header.